The code for a home-brewing assistant is finished: it takes a list of malts and hops and asks Claude Sonnet 5.6 for tasting notes. Its author now has to put money behind the account. He doesn't know where that happens, and he hopes to load just two dollars for a first test.

Credits for the Claude API are bought in the Claude Console, on the Billing page at `platform.claude.com/spending/billing`. Two dollars is below the floor, because the minimum purchase is $5 USD. Standard accounts pay with a major credit card. The credits then cover usage at the model's token rates, which for Claude Sonnet 5.6 are $2 per million base input tokens and $10 per million output tokens. He can track usage in the Claude Console as the tests run.